Something odd happens in a bedtime story app for iPhone: the tale starts over again and again, a little longer each time. The developer has been appending every piece that arrives from Claude to the text already on screen.

The app uses Claude for Foundation Models, the beta Swift package that runs Claude through Apple's Foundation Models framework on the OS 27 betas. In it, `streamResponse(to:)` on a `LanguageModelSession` delivers the response incrementally, but an element is not a delta, meaning only the newly added text. Every element is a cumulative snapshot holding the whole response so far. The fix is to overwrite the displayed text on each pass:

```swift
var storyText = ""
let stream = session.streamResponse(to: "Tell a short story about a sleepy fox.")
for try await partial in stream {
  storyText = partial.content
}
```

Here `session` is the app's `LanguageModelSession`, created with a Claude model.